**We're a parent organization with several child organizations. Can the Claude API report cost for just two of them?**

Yes, with the `organization_ids[]` filter on the beta endpoint `GET /v1/organizations/analytics/cost`. Name each child by organization UUID or `org_` ID, and add `group_by[]=organization_id` to break out cost per organization. The API key must have been created at the parent organization level, and the endpoint requires the `read:analytics` scope or an Admin API key, plus `analytics-usage-cost-2026-08-24` in the `anthropic-beta` header.

Two cases behave differently. An ID that isn't one of your child organizations matches nothing. A child organization with HIPAA readiness enabled is left out of the report, and naming one in the filter returns a 400 error.